Repository skills, the skills that Claude Managed Agents loads from `.claude/skills` in a mounted GitHub repository, are available in cloud sandboxes only. They depend on the `github_repository` resource, which is how a session mounts a repository. Self-hosted sandboxes, where your own worker supplies and runs the file and bash tools, do not support that resource, and so they have no way to load repository skills.